A support operations lead remembers a ticket-sorting agent that was archived some time ago. When he lists his organization's agents through Terraform, it isn't there, and he wants to find out when it was retired.

The agent is missing because the `anthropic_beta_agents` data source in the Anthropic Terraform provider leaves archived agents out unless asked. Its Boolean argument `include_archived` defaults to false, and setting it to true includes archived agents in the results.

Once they are included, each agent's `archived_at` attribute tells the two kinds apart. It is a String giving when the agent was archived, and it is null for an agent that is not archived.

```hcl
data "anthropic_beta_agents" "with_archived" {
  include_archived = true
}

output "archived_agents" {
  value = {
    for a in data.anthropic_beta_agents.with_archived.items :
    a.id => a.archived_at if a.archived_at != null
  }
}
```